To let the next semester's supervising attorney understand a teaching choice, a law clinic's guide keeps a one- or two-sentence rationale from the current supervisor. The choice itself is the pedagogy posture, the split of work between skill and student, and it has three values: `assist`, `guide` and `teach`. One value goes in `pedagogy_posture_default`. Client letters, memos and drafts may optionally differ through `pedagogy_posture_client_letter`, `pedagogy_posture_memo` and `pedagogy_posture_draft`. For example:

```
pedagogy_posture_default: guide
pedagogy_posture_client_letter: teach
```

These settings appear under Pedagogy posture in the guide written by `/legal-clinic:build-guide`, from the legal-clinic plugin in Anthropic's claude-for-legal repository.